**Three edits, in sequence, before handing over a draft**

An event-ticketing concierge on claude-opus-5-6 was refused partway through a reply. The `content` it received holds a `fallback` block from an earlier server-side fallback, some text ending in a newline, and a seat-lookup `tool_use` call that the app never answered. The developer wants another model to finish the reply.

Fallback credit (beta) allows this when the `fallback_credit_token` can continue the response. The refused `content` goes back after these changes, in this order:

1. Remove each client `tool_use` block that has no `tool_result`. The seat lookup goes.
2. Remove the `fallback` block. It may stay in place only if the retry sends a `server-side-fallback` beta, which the block needs.
3. If the last block is now `text`, strip its trailing whitespace.

In this example the text becomes the last block only after step 1, so trimming first would have missed the newline.